# Troubleshooting `ant apply` for Claude Managed Agents

`ant apply` is the `ant` CLI command that syncs Claude Managed Agents definition files, such as `agents/<name>.md` and `environments/<name>.yaml`, into real resources. These entries cover four surprises.

**The plan lists resources nobody meant to create.** The command was probably given `.` or a directory. `ant apply` walks a directory and creates whatever resembles a resource, which can include a Claude Code plugin's `agents/*.md` files and its `skills/*/SKILL.md` files. Pass the exact files instead:

```sh
ant apply --dry-run -v agents/triage.md environments/triage.yaml
```

With `--dry-run -v`, every field of the plan is printed and nothing is changed, so stray entries are visible before anything is created.

**The command printed a plan, exited, and created nothing.** This is what happens when no terminal is attached, for example inside a coding agent's shell. In that setting changes are applied only when `--yes` is added. The flag represents the user's approval, so a coding agent should show the dry-run plan first and add `--yes` only after the user agrees.

**A second copy of the agent appeared.** Check whether `claude-lock.json` was deleted or left uncommitted. It stores the IDs from earlier runs, and when it is missing the next apply makes duplicates. Keep it beside the definition files.

**There are now two environments, though an existing one was meant to be reused.** An environment file was written for it, and that file produces a new environment. For reuse, write no such file, leave it off the command line, and put the existing `env_...` ID everywhere an environment is named, including runtime code and a deployment file's `environment_id`.